At a travel agency, the rebooking agent pauses for a staff member's go-ahead in most sessions. Sessions started from the group-tours dashboard behave differently: they change itineraries without asking. The dashboard code supplies its own tool list whenever it starts a session.

That list explains the gap. In Claude Managed Agents on Amazon Bedrock (beta), a session can override the agent's tools, and the override replaces them. The `always_ask` permission policy saved on the agent, which makes each call wait for approval, is part of what gets replaced.

The developer therefore repeats the setting inside the override. `{"type": "always_ask"}` goes on the overriding toolset's `default_config.permission_policy` and on each of its `configs` entries (the per-tool settings) that names another policy. Any session that overrides the agent's tools and needs human approval requires the same treatment.